**Q: I pulled a session that ended an hour ago from the Compliance API, and a turn says `not_yet_available`. If I just wait, it'll show up, yes?**

It may, but there is no guarantee. On the local session messages endpoint (GET `/v1/compliance/apps/sessions/local/{local_session_id}/messages`), the `content_unavailable` reason `not_yet_available` means the turn was recorded less than about four hours ago and storage did not return its content, for example because it has not arrived yet. A later read has more than one possible outcome: it may return the content, or it may return a different `reason`. A turn that is still missing after about four hours reads `not_captured`. Write your code to accept each of those results instead of waiting for the content indefinitely.